Food-truck owners get ordering pages from a builder on Claude Sonnet 5. Its prompt already asks the model to propose visual directions before building, and owners with a brand kit supply an exact spec. The developer wonders whether a rule against generic styling would clash with either.

This system-prompt snippet works well alongside both the concrete-spec and propose-options approaches:

```text
<frontend_aesthetics>
NEVER use generic AI-generated aesthetics like overused font families (Inter, Roboto, Arial, system fonts), cliched color schemes (particularly purple gradients on white or dark backgrounds), predictable layouts and component patterns, and cookie-cutter design that lacks context-specific character. Use unique fonts, cohesive colors and themes, and animations for effects and micro-interactions.
</frontend_aesthetics>
```

For a fuller treatment, the frontend-design skill is at `plugins/frontend-design/skills/frontend-design/SKILL.md` in the anthropics/claude-code GitHub repository.